An e-commerce tool writes alt text for product photos in one running conversation on Claude Sonnet 5.5, firing the next request within a minute or two. Its developer picked longer storage for safety and suspects it is wasted money. With turns this close, the 5-minute prompt cache duration was cheaper in Anthropic's measurement of September 24, 2026, on a 20-issue triage job at the model's default `high` effort. With no pauses it cost 19% less than the 1-hour setting on average, ranging from 3% to 32% less across three runs. The 1-hour write price of $4 USD per million tokens, against $2.50 USD for 5 minutes, predicts about 20%. With 2-minute pauses before every turn, the 5-minute setting cost 21% to 24% less in every run. The tool should use the 5-minute duration.